Activity Feed history in Anthropic's Compliance API has a fixed earliest point, which is the first time the Compliance API was enabled for the organization. The feed, which logs organization events, is not backfilled with anything that happened before then. Access Transparency events break this rule. For an organization enrolled in Access Transparency, those events are recorded even while the Compliance API is off, so the feed can hold some that are older than the first enablement.